The Clinical Trial Protocol skill, part of the Claude for Healthcare plugin in anthropics/healthcare, handles two kinds of intervention. Medical devices are covered through the IDE pathway and drugs through the IND pathway. When the skill drafts a preliminary protocol, it uses the regulatory terminology appropriate to whichever of the two pathways applies. Its README lists this as the "Device & Drug Support" feature.